# Diagnosing closed and lingering connections in srt-proxy

srt-proxy is the HTTP proxy of Anthropic's Sandbox Runtime run as its own process, with a separate decider process approving each request. It bounds the memory and CPU a client can cost it and how long a TLS-terminated tunnel keeps its slot with no request moving. The timing of a closure often shows which rule applied.

**The tunnel closed 6 seconds after a response.** It had no request on it and nothing queued for the client. The `Keep-Alive: timeout=5` period and 1 more second ran out.

**The tunnel closed 10 seconds after the ClientHello.** The same idle rule applied from the start: no request was on the tunnel and nothing was queued for the client.

**The tunnel closed after five to six minutes without movement.** srt-proxy closes a tunnel 300 to 360 seconds after anything last moved if a request was not all in, a request was held back, or the client left a response. A request that reached the proxy whole may wait for its response.

**A connection stays open although the client sent nothing, or half a request head.** Check whether it is a plain connection. Plain connections have neither a request-head deadline nor an idle deadline, and no cap limits how many there are, so a client can hold one indefinitely.

**All pending requests received 503 and the proxy is gone.** This is what happens when the decider dies. The embedding host, which runs both processes, learns of it from the proxy's exit and from its own end of the decider stream and of the lifeline, the pipe it holds to keep the proxy running.